# How to run Claude Code locally on Claude Platform on AWS with an SSO profile

These steps connect Claude Code to Claude Platform on AWS, the Anthropic-operated Claude API with AWS authentication, using SigV4 request signing.

**1. Log in before starting Claude Code.** Use the AWS CLI, then select the profile:

```bash
aws sso login --profile my-profile
export AWS_PROFILE=my-profile
```

SSO is one option among several. Claude Code signs requests with credentials from the standard AWS credential chain, which covers environment variables, shared credentials in `~/.aws/credentials`, IAM roles, AWS SSO sessions, and any other sources the AWS SDK supports. Any method that produces credentials in the standard locations works.

**2. Route Claude Code away from the default Anthropic API.**

```bash
export CLAUDE_CODE_USE_ANTHROPIC_AWS=1
export ANTHROPIC_AWS_WORKSPACE_ID=wrkspc_01ABCDEFGHIJKLMN
export AWS_REGION=us-east-1
```

Replace the sample workspace ID with your own. The variable is required, and its value travels on every request as the `anthropic-workspace-id` header.

**3. Prepare for expired credentials.** Add `awsAuthRefresh` to a settings file such as `~/.claude/settings.json`:

```json
{
  "awsAuthRefresh": "aws sso login --profile my-profile"
}
```

When SSO credentials expire mid-session, Claude Code re-runs this login command and retries instead of failing. It also runs the command at startup if it can't validate your existing AWS credentials.

**4. Refresh by hand when you want to.** Once `awsAuthRefresh` is configured, run `/login`, select **3rd-party platform**, and under **Using 3rd-party platforms** select **Claude Platform on AWS · refresh credentials**. Claude Code runs the configured command and re-reads your AWS credentials with no restart.